While legal is pushing back on contract terms, the business stakeholder is usually asked for one of two things in the summary's checklist. One is simply to wait, with "nothing yet" to do until the contract is back from the counterparty. The other is a business decision, such as whether an alternative is acceptable or whether to walk away if the counterparty won't budge. Those are the two checklist options in the NEEDS CHANGES template of `stakeholder-summary`, a skill in the commercial-legal plugin of Anthropic's claude-for-legal repository.